A stargazing app explains the night sky with Claude. Its developer has three candidate models in mind for a cheaper setup and decides to perfect the prompt this week and choose among them next week.

Reversing the two weeks avoids wasted work. In an eval-driven cost-reduction search, the model is frozen first and the prompt is hillclimbed afterward, meaning it is edited and re-scored in a loop against the eval. Prompt wins do not transfer across models: measured gains of +30 and +15 points on two model families were each specific to their model. One newer model had a failure mode that prompting could not address at all.

The developer should compare model and effort combinations on the app's eval, fix the model, re-verify cache health after that decision since the cache is per-model, and only then start the prompt loop.